Anthropic's article "How leading retailers are turning AI pilots into enterprise-wide transformation" names three obstacles that retailers face beyond investment. Technology stacks are fragmented across e-commerce, POS (point of sale), inventory and CRM (customer relationship management) systems that weren't designed to work together. Seasonal demand cycles make return on investment hard to model. Teams that understand both retail operations and AI capabilities are hard to find and harder to keep. According to Anthropic, the organizations making progress have stopped treating these obstacles as reasons to wait.